A surveying firm's developer has a homemade loop that fetches jobs from a table, runs map-tiling commands on an office server and writes back the output. He has heard that Claude can hand work to his machine directly, but he can't tell which API to look at.

It is the Managed Agents API, which supports self-hosted workers: processes on your own host that claim queued sessions and run their tool calls. The API is in beta on the Claude API and Claude Platform on AWS, and it requires the `managed-agents-2026-04-01` beta header. In the Python SDK, the worker calls sit under `client.beta`. With an `anthropic.AsyncAnthropic` client, this line creates a worker:

```python
worker = client.beta.environments.work.worker(workdir="/workspace")
```

Its `handle_item()` method takes a claimed work item, downloads skills, runs tool calls, posts results back and returns. The `/workspace` directory must exist and be writable by the worker's user.